**`--prune` applied to a vault**

`--prune` is a flag of `ant apply`, the Anthropic CLI command (2.18.0 or later) that syncs Claude Managed Agents resources from files. When `ant apply --prune` removes a vault, it archives that vault, and the archiving purges the secrets the vault holds. A vault file describes only the container, so the repository has no copy of those credentials. A coding agent running `ant apply` for a user should never add `--prune` on its own initiative.